The Aiven plugin for Claude, which deploys managed databases, streaming and apps through Aiven, has three included parts. The first is a connector named Aiven, which connects to `mcp.aiven.live`. The remaining two are skills: `aiven-getting-started`, for taking an agent from zero to a working Aiven service, and `aiven-postgresql`, which covers fully managed, open-source PostgreSQL on Aiven.